Warehouse supervisors at Omar's company ignore the shift tool he generated with AI. Its buttons read "Instantiate record" and "Sync entity", terms that make sense to Omar as a developer and to nobody on the floor.

One criterion in Claude Academy's lesson "Discernment for user experience", from the "AI Fluency for Builders" course, targets this failure. It is called Clarity & Mental Model. In the course's clinic app exercise, it asks whether the output uses language and patterns that a clinic admin would recognize. The test is recognition by the person who will use the tool. Omar can apply it by putting a warehouse supervisor in the clinic admin's place, checking each label and pattern against what supervisors know, and specifying their wording when he asks AI for a revision.